Asking the user for an API key while a tool is running is demonstrated in the Python MCP Server Implementation Guide of the mcp-builder skill (`anthropics/skills`). The example tool shows the prompt "Please provide your API key:", sets the input type to `"password"`, stores the reply in `api_key`, and then runs `await api_call(resource_id, api_key)`. The request goes through the tool's `ctx: Context` parameter, which FastMCP can inject automatically, and the guide lists the method as `ctx.elicit(prompt, input_type)`:

```python
api_key = await ctx.elicit(prompt="Please provide your API key:", input_type="password")
```